# Briefing: house rules for the unattended Claude Security scan

The Claude Security plugin's GitHub Action runs a skill named ci-review in a job where no user is present. Several of the skill's rules address that setting.

**Questions.** Claude is told to ask none, at any point. The scan's fixed start confirmation is already answered, because invoking the skill is the user's "Yes". At any other place where one of the plugin's recipes would ask, Claude uses the recipe's "I don't know" default and reports the choice.

**Git.** Git is for reading only. Commands are typed plainly from the repository root, without `-C` and without variables set in front, since the job's environment already carries git's settings and Claude Code may refuse another spelling. Files are listed with `git ls-files` and read at a revision with `git show <rev>:<path>`, not `ls-tree`. Nothing is written through git.

**Paths.** The report directory is made at the absolute path `<reports>/CLAUDE-SECURITY-<ts>`, where `<reports>` is the folder named in the probe file `.git/claude-security-probe.json`. The report's prose is different: the job shows it to people in the review or on the job summary, so it carries no absolute path of the machine and names each file from the repository root.

**Commands for patch agents.** Each patch-generator and patch-verifier agent is told what the job allows. The project's documented test command is worth one try. A refused command is not attempted again in another spelling or tool, and ad-hoc probes such as `python3 -c`, `pip` or a hand-written harness are not run. The agents report what could not run and judge by reading.

**Waiting.** Claude holds its turn until every dispatched agent is done, because nothing wakes an unattended session that has ended its turn.